**Claude Tag Skills view: access and refresh rate**

The Skills view in Claude Tag analytics is open to anyone who can view their organization's Analytics dashboard. It refreshes once a day. The view, which Anthropic announced in beta on October 26, 2026 for Team and Enterprise accounts, shows how often Claude runs each skill attached in the organization's Slack channels and which of those skills go unused.